**The price of receiving tool input immediately**

Faster fragments cost a guarantee. By default the Claude API holds each tool parameter and validates it before streaming it; once that buffer is gone, no server-side validation or coercion happens. A file body may then stop halfway at the `max_tokens` limit, or the model's output may not be valid JSON at all, and the client's accumulated `partial_json` reflects that. The per-tool setting responsible for this trade is `eager_input_streaming: true`. On Claude Opus 5.6 and Claude Sonnet 5.6, adding `strict: true` keeps the check, though the input may then come in one piece at the end.